A text summary of MCP server status is available from a non-interactive Claude Code run (`claude -p`) when you send `/mcp` with nothing after it:

```bash
claude -p "/mcp"
```

For several other built-in commands, you can write the value directly after the command name, as in `/model sonnet`. The ones that take a value this way in `-p` mode are `/rename`, `/color`, `/fast`, `/effort`, and `/model`. Each form remains subject to the availability notes of its command.